An admin at a museum's digital team spots a small label beside the older connection that lets Claude search the collection records. A credential for it may have been copied, and she assumes the label tells her which recovery plan to use.

The label is the **Beta** badge on an MCP tunnel's page in claude.ai. It sends her to the leak response for research preview tunnels, but it does not pick the steps. For those she goes by the banner or token on the page:

- A banner reading "This is a beta tunnel" leads to steps that archive the tunnel permanently.
- A page reading "Use connect tokens for this tunnel," or showing a **Beta token**, has a separate set of steps that depends on what could be exposed.

An Owner reaches the page from **Organization settings > Tunnels**.